**Exempting one group from the organization's Claude Code hooks**

Writing different hooks in a group's policy doesn't exempt that group from the organization-wide ones in the Enterprise Admin Console, because policy hooks are additive. To stop the console's hooks for one group, an admin puts `"disableAllHooks": true` in the **Claude Code** section of that group's policy. The effect is wider than the console's hooks: the console's status line goes off as well, and so do the hooks and status lines that the group's developers set themselves. Whatever hooks and status line the computer's managed settings define continue to run.